**What can change about thinking within a message thread**

Partway through a conversation, an application might want to switch Claude's thinking blocks from empty to summarized. In a Claude API message thread that is allowed, since `display` remains adjustable, as does the beta `block_binding` field (beta `thinking-binding-controls-2026-08-01`). Switching the thinking type is not, because the remainder of the `thinking` configuration is fixed. The restriction applies to requests that use the `thread` field.